A Model Context Protocol (MCP) server that calls an upstream API may do so in the role of an OAuth client, and two distinct tokens are then involved. One arrives from the MCP client, and the other comes from the upstream authorization server for use at the upstream API. Sending the client's token onward instead is prohibited at the MUST NOT level by the 2026-07-28 MCP authorization specification. That prohibited practice is called token passthrough.